**The `get_weather` example of Claude tool use**

`get_weather` is the sample tool that illustrates tool use in the Claude Academy course "Claude with Amazon Bedrock". A server sends Claude the message "What's the weather in San Francisco?" along with the tool's schema, `get_weather_schema`, which describes the function. Claude replies with a `toolUse` request that names `get_weather` and supplies the location parameter. The server then fetches the weather data, for example "Sunny", and returns that result to Claude.